**Troubleshooting: missing records from List External Storage (Claude API, beta)**

These entries cover `GET /v1/organizations/external_storage`, the beta Claude API endpoint that lists an organization's External Storage.

**Only 20 records come back.** Twenty is the default for `limit`, the optional query parameter that controls results per page. Raise it as far as its maximum of 1000 (the minimum is 1), or fetch further pages.

**The list still looks incomplete after raising `limit`.** Inspect `next_page` in the response. A non-null value means that more results exist, and passing it as `?page=` retrieves them. The `page` parameter takes that opaque cursor from a previous response, so a page number such as 2 is the wrong kind of value. You have seen everything once `next_page` is null.

**A known record vanishes when filtering.** The optional `user_profile_ids[]` parameter narrows the results to External Storage bound to one of the user profile IDs supplied, which have the form `uprof_...`. Storage bound to a different profile is excluded.

**Storage with no user profile is absent from filtered results.** A list made up only of `uprof_...` IDs does not match unbound storage. Include an empty entry in `user_profile_ids[]`, since an empty entry matches External Storage that is bound to no user profile.

**The filter has too many entries.** The ceiling for `user_profile_ids[]` is 10 entries, and repeats are counted. A list of nine different IDs in which two are each sent twice contains 11 entries and is over the limit. Remove duplicates before sending, and split a longer set of profiles across several requests.